**Could someone lay out the order of events, start to finish, when Claude calls my tool from a script? I keep losing track of who acts when.**

Programmatic tool calling on the Claude API, with a supported model such as claude-opus-5-6 and code execution version `code_execution_20260120` or later, proceeds in five steps:

1. Claude writes Python in which your tool appears as a function call.
2. Code execution runs that Python in a sandboxed container.
3. When the script calls the tool function, execution pauses and the API hands you a `tool_use` block.
4. You supply the tool result, and the script picks up again.
5. After all code execution has finished, Claude receives the final output and continues the task.

Step 4 is your part. The intermediate results you supply there stay out of Claude's context window.